The Claude API and the Claude Console are both in scope when an eligible organization encrypts certain data at rest with its own key on the Claude Platform. The account type that Anthropic's changelog lists for this capability is API. Its name is customer-managed encryption keys, usually shortened to CMEK.